What an organization admin sees in the Claude Console decides where to get help with HIPAA readiness for the Claude API. A visible **HIPAA compliance** card whose **Enable** button is disabled calls for Anthropic support or the account team. No card at all has two cases. If the company confirmed that the organization processes no protected health information (PHI), use a separate organization for PHI workloads. For any other cause, Anthropic can execute the Business Associate Agreement (BAA) and enable HIPAA readiness for you; contact the Anthropic sales team.